Event contracts at Clear Street are named in three tools available to Claude: `get_event_contract_order`, `get_event_contract_trade` and `get_event_contract_cash_balance`. Digital assets appear in two, `get_digital_asset_order` and `get_digital_asset_trade`. Further tools are `get_position`, `get_order`, `get_inventory`, `get_locate_order`, `get_election` and `get_election_withdrawal`. A full name adds the prefix `studio-public-api.`, for example:

```
studio-public-api.get_locate_order
```

These eleven are among the tools of the Clear Street Studio connector in the Claude marketplace.